To compare the attempts in an eval hillclimb (round-by-round improvement of a Claude app against an eval), a reader needs one row per attempt: what changed in a single line, how it scored on held-out cases with an interval, how it scored on train cases, and the same guardrail and cost columns the status table uses. That summary, with the winner flagged, comes ahead of any case-level detail on a custom hillclimb results page, meaning one made beyond `report.html`.